Halfway through tidying a community theater's forty years of playbills, an agent on Claude Haiku 4.5 writes a farewell summary and stops. The developer is puzzled, because the harness shrinks old conversation automatically and the run could have continued.

Nobody told the model about that. Claude Haiku 4.5 has context awareness: it tracks how much of its context window is left. Claude might sometimes try to bring its work to a close as that limit nears. When a harness compacts context or lets Claude save context to external files, as Claude Code does, the prompt should describe this, for example:

```text
Your context window will be automatically compacted as it approaches its limit, allowing
you to continue working indefinitely from where you left off.
```

The memory tool pairs well with context awareness for managing the transition from one window to the next.